**When the user decides on an MCP tool call**

A prompt in Claude Desktop on 3P can let the user approve a single call, approve a data-modifying tool until the task ends, or grant a standing approval. The last choice goes away if `mcpPersistentAlwaysAllowEnabled` is set to `false`. This prompt applies outside Auto mode and bypass permissions mode, and it doesn't cover everything: in the Claude tab, built-in web search and certain read-only tools need no approval, and some tools of built-in connectors carry default policies. The remaining calls that reach the user this way go to tools the administrator left without a `toolPolicy` entry.